The pia-generation skill, part of the privacy-legal plugin in Anthropic's claude-for-legal GitHub repository, drafts Privacy Impact Assessments (PIAs) after an intake conversation with the product team. One part of that intake, headed "What could go wrong," has four questions. If the data leaked, what is the harm to the person? Could the data be used to discriminate, even accidentally? Would users be surprised this is happening? Is there an opt-out, and should there be?